Working on a laptop with no public address, Rafael would like his meeting recorder to ask Zoom every few seconds whether the media feed is ready, so he can skip setting up an endpoint that Zoom calls.

That design won't work, according to the RTMS bot example in the partner-built Zoom plugin for Claude. It marks the point as critical: "RTMS requires a webhook. There is NO polling alternative." RTMS, or Real-Time Media Streams, delivers the signaling and media WebSocket URLs through the `meeting.rtms_started` webhook, and the bot connects using them.

Rafael needs a publicly accessible HTTPS webhook endpoint, which the example lists as a prerequisite. If the webhook never arrives, the example treats RTMS as unavailable and says the bot should abort rather than look for another way to check.